`onCameraControlRequestResult(userId, result)` is the Zoom Meeting SDK callback that delivers the outcome of a request to control a remote camera. In the Zoom plugin's example, it begins moving the camera, through the example's `OnCameraControlGranted()` method, only when the result is `CameraControlRequestResult_Approve`. Any other result clears the stored helper pointer. Releasing control is a separate step that calls `GiveUpControlRemoteCamera()` and then sets the helper to `nullptr`.

```cpp
void onCameraControlRequestResult(unsigned int userId,
                                  CameraControlRequestResult result) override {
    if (result == CameraControlRequestResult_Approve) {
        OnCameraControlGranted();
    } else {
        m_currentCameraHelper = nullptr;
    }
}
```